While writing a tutoring-session scheduler on the Claude API, a developer starts sketching a separate message format for failed bookings, assuming failures need their own block type.

No such type is needed. When Claude requests a tool through a `tool_use` block, the application answers with a `tool_result` block whether the tool worked or not. Success and failure share `"type": "tool_result"`, a `tool_use_id` equal to the request's `id`, and a `content` field. A failed result puts the error text in `content` and adds `is_error`, which is the one thing that sets it apart. In Python, with `block` as the `tool_use` block:

```python
ok = {
    "type": "tool_result",
    "tool_use_id": block.id,
    "content": json.dumps(result),
}

failed = {
    "type": "tool_result",
    "tool_use_id": block.id,
    "content": str(exc),
    "is_error": True,
}
```

Here `result` is the tool's return value and `exc` is the exception it raised.